**Omnichannel Customer Support - Chatway: An Overview**

The Claude marketplace lists a plugin called "Omnichannel Customer Support - Chatway." Its stated purpose is to let people manage omnichannel customer support in Claude with Chatway. In customer service, "omnichannel" describes support that covers several communication channels together, so that a business does not handle each one as a separate operation.

The plugin's listing names five such channels. Users can reply to customers who write through website live chat, WhatsApp Business, Facebook Messenger, Instagram DMs and email. According to the listing, replies across all five are handled in one shared inbox.

Beyond replying, the listing describes four uses of AI. The first is answering questions from the user's own knowledge base, meaning the collection of reference material a business keeps for support. The second is triaging and assigning conversations, which means sorting incoming messages and directing each to someone who will handle it. The third is handing a conversation off to a human agent. The fourth is analyzing support trends.

Taken together, the listing presents the Chatway plugin as covering both the channels through which customers make contact and the work of answering, routing and reviewing those conversations from within Claude.